**Is extra prompting needed for a literature-review agent?**

Typically not. For an agent that gathers and compares published studies through the Claude API, encouragement to seek a stronger model's input early in complex work, and again on hitting trouble, is present before the developer writes a line of prompt. It comes from the built-in description of the advisor tool (beta, `advisor_20260301`), which pairs a faster executor model with a more capable advisor model. Research workloads like this one usually run well on that description alone.